A Mac user who wants to ask Claude something while staying in the app they're working in can do so from anywhere on the computer. Starting a new chat, attaching a screenshot, sharing an application window and speaking a message (on macOS 14 or later) are all possible without leaving the task at hand. The Claude Desktop feature that provides this is called quick entry, and it is available only on macOS, from version 12 onward.